**The auto-injected prompt of `memory_20250818`**

`memory_20250818`, the Claude API memory tool, brings its own system prompt. The API injects this prompt automatically, and it establishes the memory-checking protocol: "always view your memory directory before doing anything else". The memory directory is the set of files, kept by the developer's application, where the agent saves notes between sessions. Developers implement the storage but do not have to write this protocol instruction themselves.